**Replying `"block"` or a 403 does not produce a deny**

A reply of `{"action": "block"}` from an AI security server counts as a webhook failure, as does a 403 status or a body that Anthropic can't parse. In each case the organization's failure handling setting determines whether the request is blocked or proceeds without inspection. Inference hooks (Claude Enterprise only) recognize a verdict solely as HTTP 200 plus parseable JSON, for allowing and denying alike. The required field in that JSON accepts `"allow"` or `"deny"` and is named `action`.